**Q: Should I strip `stop_sequences` from requests when thinking is on? I'm worried Claude will mention `</answer>` while planning and kill its own response.**

You can leave them in. The Claude API matches `stop_sequences` only outside thinking, so Claude can write `</answer>` in its reasoning and the response keeps going. The sequence ends the response only when it shows up outside the thinking, for instance in the answer text.

```json
{
  "model": "claude-opus-5",
  "thinking": {"type": "adaptive"},
  "stop_sequences": ["</answer>"]
}
```

This also means a stop sequence can't be used to cut thinking short. For a hard limit that covers thinking and text together, set `max_tokens`.